**Our security reviewer wants to know what the remote Microsoft 365 connector for Claude Desktop on 3P can read. Which Graph scopes does it ask for?**

It requests delegated Microsoft Graph permissions. The read permissions include:

- `User.Read`: the signed-in user's profile
- `Mail.Read`, `Mail.Read.Shared`: mail in the user's and shared mailboxes
- `Calendars.Read`, `Calendars.Read.Shared`: events in the user's and shared calendars
- `Files.Read.All`: OneDrive and SharePoint files the user can access
- `Sites.Read.All`: SharePoint site content the user can access
- `Chat.Read`, `ChatMessage.Read`: Teams chat messages the user can access

It also asks for `offline_access`, which lets the desktop refresh its token without prompting again. Tell your reviewer that the same consent screen lists write permissions too, such as `Mail.Send` and `Files.ReadWrite.All`.